**Changing the quality level of shared video in a Zoom web app**

An app that shares its screen through the Zoom Video SDK for Web may need to change the quality of the shared video, for example to the level named `VideoQuality.Video_720P`. The chosen `VideoQuality` value is handed to a single awaited method on the media stream (`stream`). That method is `updateSharedVideoQuality`, which the Zoom plugin in the anthropics/knowledge-work-plugins repository demonstrates in its guide to screen sharing:

```javascript
// Update shared video quality
await stream.updateSharedVideoQuality(VideoQuality.Video_720P);
```